Verify with CLEAR is the identity step when connecting HealthEx, a health records connector, to Claude. It typically asks for a phone number, an email address, a selfie, and photos of the front and back of a valid US government ID. CLEAR moves the user from desktop to phone with a text code or QR code, then automatically returns them to the HealthEx connector on the desktop. The overall setup takes a few minutes and also requires health portal logins. Claude Pro, Max, and Ultra users in the United States are eligible.